A closed or offline laptop doesn't stop Shahboz Ibragimov's agents from running on time, and he keeps no cron jobs on the side. The Anthropic sales rep explained in October 2026 that cadence and timezone are settings he enters in the Console, beside the instructions and tools of the deployed agent. This background running comes from Claude Managed Agents, where a schedule belongs to the agent's deployment.